**Why the smb-onboard skill treats onboarding as a conversation**

Anthropic's Small Business plugin, published in the GitHub repository anthropics/knowledge-work-plugins, includes a skill called smb-onboard that guides Claude through setting up a business owner. Its reference file, gotchas.md, names five mistakes to avoid: skipping the prove-value step, asking all five interview questions at once, saving the business profile without showing it first, pitching the platform instead of the capability, and recommending a vendor because it is the one the plugin supports. Each entry comes with a reason.

The prove-value step is a real run on a newly connected tool. The file says this step makes the owner trust that the setup is worth completing and separates the skill from a form-filling exercise. Without it, the "aha" moment never lands, and the owner leaves not knowing what they just enabled.

The interview covers the kind of business, the number of employees, top headaches, tools used and how often the owner wants check-ins. Claude is told to ask one question, receive the full answer, and then ask the next. Five questions together feel like a form, the file argues, so owners skim-answer or drop off, while conversational pacing brings richer answers and higher completion.

For the business profile, the instruction is to show the draft, wait for approval and then write. Silent writes feel intrusive and take away the chance to fix misheard answers. A preview confirms that Claude understood and often draws out a correction the owner would not have volunteered.

On recommendations, the file reasons that owners already know what HubSpot, QuickBooks, Gmail and Calendar do. A recommendation that reads like a product page lands as an ad rather than advice and the owner tunes out, so Claude is told to describe the capability.